After enabling a backup model for her lyric-writing tool, a developer deleted her own error handling, expecting the backup to cover anything that went wrong. Users soon met polite "I can't help with that" replies, rejected requests, and failures during busy hours, none of them retried.

Fallback on the Claude API responds to a safety classifier's refusal, a 200 with `stop_reason: "refusal"`. Three other kinds of decline don't trigger it:

- Claude declines in its own words: a 200 response with ordinary text.
- Input or copyright validation rejects the request: a 400 error.
- A rate limit, overload, or server error occurs: a 429, 529, or 500 error.

Each symptom her users saw fits one of those three. She needs her own handling back for the 400, 429, 529, and 500 errors, and a decline worded by Claude reaches the app like any other text reply.